**Status of the Contact Center Web runbook within its skill**

The Contact Center Web 5-Minute Preflight Runbook, part of the partner-built Zoom plugin in Anthropic's knowledge-work-plugins repository, states its own status near the top: it "is an operational convention (recommended), not a required skill file." The same note names `SKILL.md` as the skill's entrypoint. The runbook's file, `RUNBOOK.md`, is therefore a recommended companion checklist for Zoom Contact Center web work and is not the file through which the skill is entered.